The `--client-secret` flag is given with no value when Asana's V2 MCP server is added to Claude Code through `claude mcp add`:

```bash
  --client-id YOUR_CLIENT_ID --client-secret \
```

Written this way, it triggers a hidden prompt, and the user pastes the Client Secret from their Asana OAuth app there. The secret is then stored in the operating system's keychain. This behavior is described in the `/asana-setup` command of the Asana plugin in anthropics/claude-plugins-official.